**We log every API response. If I pass a GitHub token while mounting a repo in Claude Managed Agents, does it come back in the response body? A Python example of the call would help too.**

It does not come back. API responses never echo `authorization_token`. Claude Managed Agents (beta) uses the value to clone the repository and to push to it. Here is the Python call, given an existing `agent` and `environment`:

```python
session = client.beta.sessions.create(
    agent=agent.id,
    environment_id=environment.id,
    resources=[
        {
            "type": "github_repository",
            "url": "https://github.com/org/repo",
            "mount_path": "/workspace/repo",
            "authorization_token": "ghp_your_github_token",
        },
    ],
)
```

This clones `org/repo` into `/workspace/repo` in the session sandbox. The token is still part of the request you send, so any logging of outgoing requests would capture it.